**Turning an MCP request into a task**

To run a request as a task in the Model Context Protocol's experimental `2025-11-25` tasks design, the client generates a unique string identifier and supplies it as the required `taskId`. It can also ask for results to be retained after completion by adding the optional number `keepAlive`, in milliseconds, so `60000` requests one minute. Both values go in `_meta` under one key:

```json
{
  "modelcontextprotocol.io/task": {
    "taskId": "786512e2-9e0d-44bd-8f29-789f320fe840",
    "keepAlive": 60000
  }
}
```

That key, `modelcontextprotocol.io/task`, is defined in SEP-1686 (Tasks, created 2025-10-20), now kept as a historical record.